For an upcoming conference, an event planner named Idris created a new Slack channel and also started a group chat with four vendors' coordinators. He asks his administrator to make the events team's Claude tools available in both.

Those tools are in a Claude Tag Bundle, which holds Plugins, repositories, credentials, and domains. The administrator would use Attach Bundle from the beta Organization API:

```
POST /v1/organizations/claude_tag/bundles/{bundle_id}/targets
```

Two rules shape her answer. First, the Slack channel or workspace must be set up already, since attaching never sets a channel up. If the conference channel isn't set up yet, that has to happen before the call. Second, a group direct message takes no Bundle, and trying to attach one returns 400. The group chat is therefore ruled out, and the channel, once set up, is where the Bundle can go.